**Q: I copied `cma-with-egress` and `cma-with-repositories` into my self-hosted Claude Managed Agents sandbox image and made them executable. Does the worker pick them up by itself?**

Installing them isn't enough; they go in front of the command that starts the worker:

```text
cma-with-egress cma-with-repositories ant beta:worker run ...
```

Both run before the worker starts. `cma-with-egress` points the session's tools at the egress gateway when your server runs one, and `cma-with-repositories` clones the session's repositories.

One case lets you skip the prefix. If your image runs `kubernetes/sandbox/worker.sh` from the release archive, that script already launches the worker with both helpers in front. The two files still need to be installed in `/usr/local/bin` and executable.